A film festival's programming tool asks Claude to slot two hundred screenings into six cinemas. Requests go through the LiteLLM gateway at `/chat/completions`, and the largest schedules time out before the first word appears. The tool displays no reasoning at all.

Hiding the reasoning doesn't help here. During thinking, the Claude API keeps a stream open with empty events, and LiteLLM's OpenAI-format routes, `/chat/completions` among them, drop those events. The client hears nothing, so long thinking can run past its timeout whether or not summaries are ever shown.

One of these changes is enough:

* Give the client a longer timeout.
* Call LiteLLM's `/v1/messages` route.
* On a LiteLLM proxy, add `sse_keepalive_ping_interval_seconds` with the value `15` under `litellm_settings` in the configuration file.

The festival's developer controls only the client, so the choice is between the first two.